**Tools in Subtotal: For Shoppers**

Subtotal: For Shoppers, the Claude marketplace plugin that connects Claude to a shopper's own purchase history from retail accounts linked through Subtotal, provides six tools:

- `disconnect_account`
- `disconnect_brand_access`
- `get_purchases`
- `link_retailer_account`
- `list_accounts`
- `list_retailers`

With the plugin, a user can link a retail account, ask about purchases, see linked accounts and the brands receiving purchases from each, stop a brand from receiving purchases, and disconnect an account.